Three products share one Claude Console organization at a fitness company: a workout planner, a nutrition chat and a coach dashboard, each in its own workspace. The lead of the planner wants to see a message that Anthropic flagged, and asks whether the credential she gets will be confined to her workspace.

It won't be. On Claude Platform, a flagged message listed in a Safety Case (the review item that Anthropic sends for the team to investigate) is read through the beta Safety Cases API with an access token holding the `flagged_messages:read` scope. Getting the token takes the admin role in the Claude Console organization. Once issued, it covers all workspaces in that organization, even when it was obtained for a single one. Her token would therefore also read messages listed in Safety Cases from the nutrition chat and the dashboard.